# Passing and Failing Slides Under the pitch-deck Skill's Checklist

The pitch-deck skill in Anthropic's anthropics/financial-services repository fills investment banking PowerPoint templates with source data. Its Final Quality Checklist separates finished slides from unfinished ones, and the table below compares the two across its content and formatting items.

| Element | Fails | Passes |
|---|---|---|
| Template sections | Some left unfilled | Every one holds appropriate data |
| Placeholder text | `[bracket]` text remains | None remains |
| Citations | Missing from footnotes | All included in footnotes |
| Footnote numbers | No matching note | Each has a Notes entry |
| Contrast | Text hard to read | Text readable against all backgrounds |
| Tables | Pipe- or tab-separated text | Actual table objects |
| Chart and table size | Thumbnails | Designated areas filled |
| Bullets | Mixed within a section | Consistent within each section |
| Font sizes | Differ among same-level boxes | Match among same-level boxes |
| Slide edges | Content runs beyond them | Content stays inside them |
| Instruction boxes | Colored box left, or kept with data dumped inside | Reformatted or removed |

The first four rows belong to the checklist's Content Mapping part, and the next six belong to Formatting. The last row concerns the colored guidance boxes that a template uses to say what content belongs in an area. The final output may contain none of them.

Passing every row does not prove that the deck looks right in its target application. The skill validates with LibreOffice, whose rendering may differ from PowerPoint's. For that reason the checklist ends with Claude recommending that the user validate the file in Microsoft PowerPoint before distribution.